**Why did my Outlook chat reset when I told Claude to forget my writing style? And what if it was still going through my sent mail?**

The reset is intended. In Claude for Outlook, "Delete what Claude has learned about my writing" (under "Writing style" in the add-in's settings) starts a new chat because the open chat holds text from the scratchpad, which is one of the things the option deletes.

If a read of your sent mail is in progress at that moment, the option stops it or keeps it from saving anything. A chat that you have open in another pane is not closed. It stays open, but if it had read the scratchpad, it can no longer save the scratchpad.